The Zoom Cobrowse SDK accepts plain HTTP in one situation only: loopback or local development. In production, HTTPS must be used. The get-started guide in the Zoom plugin (anthropics/knowledge-work-plugins) states this rule in its common questions, and its troubleshooting advice for a failed connection is to check that HTTPS is in use, or a loopback host for development.